An agent's status line may change too rarely even though progress updates are turned on with the Messages API beta display setting. Progress updates are Claude's brief notes on what it found and what it does next. To raise their number on a supported model such as Claude Opus 5.5, tell Claude when to write them. Before the first tool call and at the end of the task are two such points. That instruction belongs in the system prompt.